Customer-managed encryption keys (CMEK), the Claude Platform feature for encrypting certain stored data with a key the organization controls, cover two parts of the platform: the Claude API and the Claude Console. In Anthropic's Claude changelog, the entry that announces CMEK gives its account type as API.